A content-carrying mid-conversation system message in the Claude Messages API is a `role: "system"` entry holding `text`, `tool_addition`, or `tool_removal` blocks. It has two placement requirements. Directly before it must be a `user` turn, which may be one containing `tool_result` blocks, or an `assistant` turn that ends in a server tool result. After it, either `messages` ends or an `assistant` turn comes immediately.